**Odd one: a PDF link fetches fine in a brand-new chat, but fails late in a long conversation full of screenshots. Same URL. What's different?**

The screenshots are the likely cause. A request to the Claude API has PDF page and size limits, and any PDFs and images already in the conversation count toward them. If adding the fetched PDF would push the request over, the web fetch tool returns a `web_fetch_tool_result` that is an error with the code `content_too_large`:

```json
{
  "type": "web_fetch_tool_result_error",
  "error_code": "content_too_large"
}
```

A fresh chat has nothing else using up those limits. Remove earlier images and PDFs that you no longer need from the messages and try again, since that can let the fetch succeed.